Six months ago a developer tuned the reasoning depth for her game studio's bug-triage bot and then deleted the test files. Since then the system prompt has been rewritten, and the bot now handles long crash reports as well as short player complaints. She wonders whether the old setting still fits.

It may not. An effort curve, the measured relation between `output_config.effort`, pass rate and cost on the Claude API, is specific to both the workload and the model. Three events call for a new sweep: a model migration, a major prompt change, or a workload shift. Her bot has had two of them.

She should rebuild the sample requests and the outcome check, rerun the sweep, and this time keep both in a recorded location. The next migration, major prompt change or workload shift can then be measured with the same materials.